A contributor has just submitted a new Confluent agent skill, and Fenna, who looks after the repository that holds these skills, has to decide whether it meets the project's standards before she approves it. She wants to know which yardsticks a review should apply.

The Streaming Skills Plugin in the Claude plugin marketplace includes `confluent-skill-reviewer` for this job. Its listing says that it reviews a Confluent agent skill "in this repo" against four things:

1. the Agent Skills spec (agentskills.io)
2. the Confluent conventions in CLAUDE.md
3. the PR template gates
4. the evals-as-contract rule

The scope matters for Fenna. The description ties the review to skills in the plugin's own repository, so `confluent-skill-reviewer` fits her task when the submitted skill lives there.